**Running agents in your own sandbox and wanting them to remember**

A team hosting its own Claude Managed Agents environment asks whether sessions there can keep memory between runs. On Claude Platform on AWS the answer is no, and Claude Models on Google Cloud (Anthropic managed) doesn't support it either. Where the combination is supported, nothing changes from the cloud procedure: list the memory store (beta) in the session's `resources` when creating it. Other resource types won't be accepted, because self-hosted environments take only `memory_store` entries.